**For tracing, I want to link each tool call to the script run that triggered it. Does the Claude API expose that relationship?**

Yes, through `caller.tool_id`. In programmatic tool calling, Claude's code runs in a code execution container, and that run appears in the response as a `server_tool_use` block. Each `tool_use` block produced by the code has a `caller.tool_id` equal to the `id` of that `server_tool_use` block.

Suppose the code execution block has `"id": "srvtoolu_abc123"`. A call that its script made then looks like this:

```json
{
  "type": "tool_use",
  "id": "toolu_xyz789",
  "name": "query_database",
  "input": { "sql": "<sql>" },
  "caller": {
    "type": "code_execution_20260120",
    "tool_id": "srvtoolu_abc123"
  }
}
```

Match on `srvtoolu_abc123`. The other ID, `toolu_xyz789`, identifies the tool call itself.